The webhook route `POST /webhooks/sentry` in the Sentry autofix quickstart for Claude Managed Agents verifies each delivery's signature. It returns 401 when `SENTRY_CLIENT_SECRET` comes from a different integration or a proxy re-serialized the body, since the signature covers the exact bytes Sentry sent; copying the Client Secret again is the fix for a wrong secret. When the event is not `issue` / `created`, or `SENTRY_PROJECT` does not match the issue's project slug, it returns:

```json
{"ignored": true}
```